**Six beta items among refusal and safeguard features**

Six safety-related items carry beta status for Claude applications on a Google Cloud project. Three concern fallback under classifier refusals, which can be server-side or client-side, with fallback credit as the third. The remaining three are the Safety Cases API, Enterprise Frontier Safeguards for customer traffic, and Enterprise Frontier Safeguards itself. Streaming refusals and classifier refusals are available with no beta label. The offering in question is Claude Models on Google Cloud (Anthropic managed), where Anthropic runs the Claude API.